# Worked Example: A Scaling Need Travels Through the MCP Enterprise Interest Group

An infrastructure engineer operates Model Context Protocol (MCP) servers across several regions and finds that latency and horizontal scaling raise questions the protocol does not yet answer. She brings the issue to the MCP Enterprise Interest Group (Enterprise IG), which documents such production gaps.

**Classification.** Latency and horizontal scaling are non-functional requirements at the transport level. The Enterprise IG bundles needs of this kind and provides them as input to the Transports Working Group (Transports WG), so that group is the destination.

**Form of the output.** The engineer's first idea is to have the Enterprise IG author a SEP, a proposal for a concrete change to the MCP specification. The group cannot take that route, because writing or owning SEPs is out of its scope. It produces problem statements, use cases and recommendations, so her material is shaped into a recommendation.

**Approval.** The recommendation goes up on GitHub for a 7-day review period. The group uses lazy consensus among its participants: if the seven days pass with no objection raised, the recommendation counts as approved.

**Delivery.** Packaging and handing over approved recommendations is the facilitators' responsibility. The charter names two facilitators, Raghu Chandra (Independent) and Yannj_Fr (MCPApps Builders), both on 6-month terms. They deliver the recommendation to the Transports WG.

**Afterwards.** Any actual change to the specification that follows is driven through the appropriate Working Group rather than by the Enterprise IG.